**What `permissions.denyInsteadOfPrompting` doesn't dismiss**

`permissions.denyInsteadOfPrompting` set to `true` makes Claude Code deny tool calls that would wait on a permission prompt, but it doesn't remove every wait. A session can still pause on the workspace trust dialog and on project MCP server approval. Answer both before you leave the session running. The setting requires Claude Code v2.1.319 or later.